Dead air or stretched mouth movement is what spare seconds turn into on Seedance 2.0, since the model fits the audio to whatever duration was requested. Padding a segment to "be safe" is therefore discouraged. An extra 1-2 seconds is justified only when a real gesture follows the spoken line (a turn to camera takes about 1s) or when the final segment needs a second for a smile, wave or product hold to register and land the call to action. Both the warning and the exceptions come from the QuickDesign skill.